What a business spent and what was coded in its accounting ledger can differ at month end. Card and expense detail is how Anthropic's small-business plugin closes that gap, and the two tools that it names for this detail are Ramp and Expensify. They are among the additional systems that the `month-end-prep` skill can reconcile, with their mapping recorded in the skill's `reference/v2_sources.md` file.